`Ctrl+Enter` in Claude Code (v2.1.275 or later) sends queued messages now, and its effect on the running turn depends on the situation. When Claude is running shell commands, subagents, or other work that can move to the background, that work goes to the background and keeps running, and Claude reads your messages in the same turn. Claude Code interrupts the turn instead when Claude is only writing a response, when it's running something that can't be backgrounded, or when you queued a `!` shell command ahead of your messages. Before v2.1.281, the key interrupted the turn even when the work could have moved to the background.